**What is the Pyright LSP thing in the Claude marketplace? Is it a separate app?**

It is a plugin for Claude Code. Pyright LSP takes Pyright, Microsoft's high-performance static type checker for Python, and integrates it into Claude Code as a Python language server. A static type checker examines the types in your code without running it. The marketplace listing describes the plugin's purpose in one line: "Python language server (Pyright) for type checking and code intelligence". In practice, Pyright produces diagnostics about your Python files, and according to the listing, Claude uses them to identify type errors and offer more accurate code suggestions.